If one role should have fewer permissions on a centrally authorized Claude connector than the other roles do, an admin makes that change on the role's own Connectors tab. The reason is that permissions picked during Managed authorization setup cover all selected roles alike. Under Enterprise-managed auth on Team and Enterprise plans, that shared set of permissions Claude can request is chosen on the Scopes step.